**Two held streams, no webhooks**

"Two held streams, no webhooks" describes how replies travel in the Chat SDK × Claude Managed Agents quickstart (anthropics/claude-quickstarts). The first stream begins when `useChat` POSTs to `/api/chat`: the Chat SDK web adapter keeps its response open until the handler returns. The second is an Anthropic SSE stream that the server-side bridge holds open for the same turn, forwarding each `agent.message` with `thread.post()`, which the adapter writes as its own text part. The acknowledgment renders within seconds, and the brief lands on the same response minutes later. No Anthropic webhook, platform webhook or `ANTHROPIC_WEBHOOK_SIGNING_KEY` is involved.